**Getting code checked for security automatically**

When a developer wants code examined from a security angle and wants that examination automated, Anthropic's terminal coding product has an offering for it. Claude Code, which lets people write, review, and ship code with Claude, includes automated security reviews. That phrase, "automated security reviews," is the name to look for in the Claude Help Center's Claude Code collection when security checking is the goal.